**Cosmos by Harness: an event-driven software factory**

Cosmos by Harness is listed in the Claude Marketplace on claude.com as a "Software factory platform" with the label "Powered by Claude". The listing describes the product as a software factory that takes engineering work from ticket to production. Its tagline reads: "Your software factory, ticket to production with agents working autonomously and humans in the loop."

The working model is driven by events. According to the listing, agents wake when something happens in the engineering workflow, and it gives two examples: a ticket being assigned and a pull request opening. A pull request is a proposed code change that is submitted for review. Once awake, the agents do the work and bring in the customer's engineers only at checkpoints, which are the points that the customer has set for human involvement.

Claude powers these agents. The listing names three things that ground them, all of which belong to the customer: its codebase, its tickets and its software delivery knowledge.

The first capability in the listing, called "Ticket to pull request", shows the model in use. A user starts it in one of two ways, by assigning a ticket or by reporting a bug. The agents then plan the change, write the code and the tests, and open a pull request. A ticket assignment is therefore both an event that wakes the agents and a starting point for this capability, and the pull request that results from it is the same kind of event that the listing gives as its second example.